**Skill and artifact analytics for an org, Python SDK. Which methods?**

Two `list(**params)` methods on `client.organization.analytics` cover this in the Anthropic Python SDK:

```python
skills = client.organization.analytics.skills.list()
artifacts = client.organization.analytics.artifacts.list()
```

For skills, the SDK calls GET /v1/organizations/analytics/skills and returns `SyncPageCursor[AnalyticsSkillActivity]`. For artifacts, it calls GET /v1/organizations/analytics/artifacts and returns `SyncPageCursor[AnalyticsArtifactActivity]`. A `SyncPageCursor` is a cursor-paginated result, and the type in brackets is the type of each item. Both resources attach straight to `analytics`, unlike chat project activity, which is reached through the longer chain `client.organization.analytics.apps.chat.projects`.